An engineering manager reviewing conference sessions for his team skips anything that is only slides. He asks how the session on splitting up an oversized agent was meant to be taught, and what participants would have had in front of them.

The workshop "Tool, skill, or subagent? Decomposing an agent that outgrew its prompt" at Code w/ Claude 2026 Tokyo was designed as a hands-on exercise. Its description promised, "You'll learn the decision framework by doing". The plan had three parts. Participants were to inherit an existing inventory agent 402 lines long. They were then to decompose it live on Claude Managed Agents, deciding which logic belonged in a tool, a skill, or a subagent. After every change they were to run evals, meaning tests of the agent's behavior, in order "to see what flips".